A clinic whose state has no deadline plausibility checks in Anthropic's legal-clinic plugin can build them from its state's rules. For each deadline type it handles most often, the supervisor writes a row with four items: typical range, triggering-event handling, computation-of-time rule and short cite. The rows go into a copy of `references/plausibility-bands/IL.md`, which is saved as `references/plausibility-bands/{state}.md`. Re-running `/legal-clinic:deadlines` is the last step in this procedure, which the `deadlines` skill in the claude-for-legal repository lays out.